Each value that Claude generates for a prompt template's variable is requested inside a tag named after that variable, and the variable name need not be repeated within the tag. The value has to be full and complete. In the Claude Cookbook's Python notebook for synthetic test data, these per-variable tags are grouped in a single `<variables>` block, which makes up the test case. The request to Claude states the rule as follows:

```
The output format should consist of a tagged block for each variable, with the value inside the block
```